Cache diagnostics gives a Claude Messages API response a `diagnostics` field that reports whether the request changed from the previous one. Whether the prompt cache hit is a different matter, reported by `usage.cache_read_input_tokens`. Read side by side, the two show where to look for a problem. The pairing is valid only on a turn that sent a real response `id` as `previous_message_id` and received a finished comparison. First turns, pending comparisons (`cache_miss_reason: null`) and the types `previous_message_not_found` and `unavailable` fall outside it.